**Hooks files and inline hooks objects in a Claude Code plugin**

A hooks file named by the `hooks` key of a Claude Code plugin's `plugin.json` must put its event map (the object keyed by hook event names such as `PreToolUse`) inside a top-level `"hooks"` key. This matches the shape of `hooks/hooks.json`. A file that holds only the bare event map fails to load. An inline hooks object in `plugin.json` differs: it is the event map itself and takes no wrapper. A correctly wrapped file looks like this:

```json
{
  "hooks": {
    "PreToolUse": [
      {
        "matcher": "Bash",
        "hooks": [
          { "type": "command", "command": "\"${CLAUDE_PLUGIN_ROOT}\"/scripts/check-command.sh" }
        ]
      }
    ]
  }
}
```